**Where to begin a multi-step task when Chat and Cowork are separate**

To have Claude work through a task from a description of the result, you use the message box that you already use for chats. If it lists **Chat** and **Cowork** as two choices (the legacy setup), open Claude Desktop or claude.ai/new, pick **Cowork**, write what you want done in ordinary words, and send it. Sending that message is what starts the Claude Cowork session. Accounts whose message box doesn't show the two separate choices follow a different procedure.